The written-consent skill of Anthropic's corporate-legal plugin (anthropics/claude-for-legal) has a gate for a major one-off board action combined with a same-day signature request. When it triggers, the skill tells Claude to stop, decline to mark the consent ready to sign, and draft nothing until the user explicitly chooses one of two paths. On path 1, the skill drafts, outside counsel reviews, and signatures come afterwards. On path 2, outside counsel is already on the deal and has cleared the draft path: the user says who reviewed and when, and the skill proceeds with a note that outside counsel has the draft.